**Which button in Settings starts a Claude Pro subscription on iOS?**

*I've got Settings open in the Claude iPhone app. I was hunting for something labeled "Subscribe." What should I actually tap to pay for Pro?*

Look for the card titled "Get more Claude" and tap its "Upgrade" button. In the Settings screen of the Claude app for iOS, that button is the entry point for subscribing to the Claude Pro plan. The labels to remember are "Get more Claude" for the card and "Upgrade" for the button on it. Two steps follow: tap "Get Pro plan," then follow the payment instructions to complete the in-app purchase.